Three placement mistakes keep a skill from being found when a session in the Claude Managed Agents beta mounts a GitHub repository. Dropping the file straight into `.claude/skills/SKILL.md` leaves it too shallow. Adding a grouping folder, as in `.claude/skills/tools/code-review/SKILL.md`, makes it too deep. Using `skills/code-review/SKILL.md` puts it outside `.claude`. Each fix lands on the same layout, a single named directory per skill at the repository root: `.claude/skills/<skill-name>/SKILL.md`.